Moving a table from Excel onto a pitch deck slide can bring along unwanted calculations, leave the table too small, cut off text, or alter its look. Four steps address this: exclude any source data or calculations and paste the formatted table alone, enlarge it to fill the area designated for it, verify the column widths against truncation, and inspect colors, borders and fonts in case they need fixing. These steps come from `formatting-standards.md`, a reference file in the Pitch Agent plugin's pitch-deck skill in Anthropic's anthropics/financial-services repository.